A trainee in her first month at an advisory firm watches a senior colleague prepare for a review with Claude and asks, "So who is actually advising the client here?"

The README of Anthropic's Claude for Financial Advisors plugin draws the line explicitly. Claude gathers, organizes, summarizes, compares and presents information. The advisor exercises judgment, makes the recommendation and gives the advice. When her colleague receives a summary or a side-by-side comparison, that material is input for his own decision, and the recommendation that reaches the client is his.

The README also states what the plugin is for: "Educational and operational support for advisors; not investment, legal, or tax advice." The trainee can treat its output as preparation for the advisor's work, not as the advice itself.